# Briefing: Claude adoption at Syracuse University

**Background.** Syracuse University is a private research university in New York with more than 20,000 students. In October 2025 it issued a Claude license to every student, faculty member and staff member. The figures below come from Anthropic's customer case study of the deployment, which used Claude Enterprise.

**Growth by group.** All three user categories grew steadily from October through April. Peak daily active users rose as follows:

| Group | Growth, October through April |
|---|---|
| Students | 394% |
| Staff | 214% |
| Faculty | 146% |

Students grew fastest and faculty slowest, although faculty use still more than doubled. The case study also put weekly active usage at 80-90% among licensed users.

**Leadership.** Use extended to the top of the organization. Of the 139 members of the university leadership team, 123 were active Claude users, which the case study treated as a sign of top-down institutional commitment.

**Depth of use.** Two observations concerned how people worked with Claude, beyond how many logged in. Ryan Elstad, Senior Director and Architect for the university's Data and AI team, pointed to the rapid adoption of Claude connectors, which link Claude to other software; examples include Microsoft 365, Confluence and Jira. The case study also reported that the majority of conversations at Syracuse included file uploads rather than text-only prompts.